Sales teams that lose whole days answering the same questions about opening hours, stock and prices have little time left to close deals. At mid-sized Latin American businesses the software market adds to the difficulty: basic products fall behind as a company grows, and top-tier enterprise automation is too expensive and complex. According to the Claude Platform customer case study, this is the problem that the Chilean startup Vambe built its conversational AI platform to solve.